`AnalyticsPluginGroupBy` and `AnalyticsSkillGroupBy` are types in the Claude organization Analytics API that name a dimension for grouping activity. The first applies to plugin activity and the second to skill activity. They accept identical values:

```
AnalyticsPluginGroupBy = "product" or "rbac_group_id" or "user_id"
AnalyticsSkillGroupBy = "product" or "rbac_group_id" or "user_id"
```

Either kind of activity can therefore be grouped by product, by group or by user.